The `search_result` content block lets Claude cite text that you supply, and each citation carries the `source` and `title` you gave the block. Claude Platform makes this block type available on every model. The supported list includes `claude-opus-5-6`, `claude-sonnet-5-6`, `claude-haiku-5-5` and `claude-fable-5-2`, along with `claude-opus-4-5-20251101` and `claude-haiku-4-5-20251001`. The feature has stable status and suits RAG (Retrieval-Augmented Generation) applications, where answers need attribution to your documents.